**Why not rewrite the vendor's clause?**

Swapping out a whole clause in a vendor's contract has three costs: it comes across as aggressive, it obliges the counterparty to read the clause again from the start, and it discards wording that needed no change. The message it carries is "we threw out your drafting." Because a redline (marked-up edits to a draft) serves the negotiation and is not meant as a rewrite, the smallest possible edit is preferred. That is the position Anthropic's claude-for-legal repository gives Claude in the commercial-legal plugin's `vendor-agreement-review` skill.